The `target` block of `anthropic_federation_rule`, a resource of the Anthropic Terraform provider, names the identity that tokens minted via the rule act as. It has a single required nested attribute, `service_account`. Inside that, `service_account_id` is an optional String holding the tagged ID of the service account to mint tokens for.

```terraform
target = {
  service_account = { service_account_id = "svac_01SDCCSbTxrXDpWc1phhtcfK" }
}
```